Months ago, a site reliability engineer at an online travel agency added an extra beta header value to the Terraform block that links Anthropic to her company's private MCP servers. Now the API has stopped accepting that value, and she needs to get her configuration working again.

The block is an `anthropic_beta_tunnel` resource from the Anthropic Terraform provider, which manages an MCP tunnel. Its optional `betas` argument is a list of strings sent in the `anthropic-beta` header, on top of `mcp-tunnels-2026-06-22` (always sent) and the provider's `betas`.

The fix has two steps. First she corrects the `betas` list in her configuration. Then she applies it with this command:

```shell
terraform apply -refresh=false
```

When `betas` is the only thing that changes, the resource is updated in place and the tunnel is not replaced.